Copying an object-valued setting from a Claude Tag API payload straight into a Terraform file isn't a safe shortcut. Settings that are objects in this API (in beta, for Claude Enterprise organizations only) are written in a different form in Terraform, and `guest_policy` is one such case. To see what each resource actually accepts and exposes, look up its arguments and attributes in the Terraform Registry under the `anthropics/anthropic` provider.